**Q: I just installed Anthropic's ip-legal plugin. Can I point `/ip-legal:oss-review` at my dependencies right away, or is there setup first?**

There is setup first. The `oss-review` skill in the claude-for-legal repository tells Claude to read the practice profile at `~/.claude/plugins/config/claude-for-legal/ip-legal/CLAUDE.md` before scanning any dependencies. If that file is missing or still contains placeholders, Claude is told to stop and run `/ip-legal:cold-start-interview`.

The profile supplies three things: who owns open source (OSS) review on the team, which is often engineering with legal sign-off; the escalation routing for copyleft obligations; and the work-product header to prepend. If the profile has an OSS policy uploaded, Claude reads that too. That policy is the source of truth for which licenses the team accepts, which trigger review and which are banned.